Opening with the value, rather than with "We're thrilled to announce" or "Exciting news!", is the rule for a small business's social captions when Claude writes them from an approved brief. After the hook come a single product benefit and a call to action, finished with three to five hashtags instead of 30. The tone follows the markers given in the brief. These instructions belong to the canva-creator skill in Anthropic's small-business plugin.